Pasting a hand-written recap of earlier lessons into every prompt is how a woodworking-course chatbot currently tracks a student's half-built bookshelf. The recaps keep growing, so the developer is comparing replacements and noting the basic properties of each one.

Claude's memory tool fits the job. Through the Messages API, Claude asks to create, read, update and delete files under `/memories`, and the application carries out each request and answers in a `tool_result` block. Notes are read on demand instead of being loaded up front.

One property for the comparison is zero data retention (ZDR). The memory tool is ZDR eligible, so a developer who needs ZDR is able to adopt it. That eligibility has an exception: restrictions apply when the chosen model is one of the Covered Models. The status covers `/v1/messages` requests with the `memory` tool.